**Q: Champion kit for Claude Code. Where is it? The docs page at code.claude.com barely has anything on it.**

That's expected, because the Champion kit itself is hosted on claude.dev. Go to https://claude.dev/champion-kit/ to read it. The Claude Code docs page at https://code.claude.com/docs/en/champion-kit only gives a one-line description and links out to that address. The kit is a playbook for engineers advocating Claude Code internally, covering what to share, how to answer questions, and how to grow adoption on a team, and the full text is at the claude.dev link.